**The `page_location` citation type**

`page_location` is the citation type that the Claude API's citations feature uses for PDF documents. A citation of this type carries two page fields, `start_page_number` and `end_page_number`, in addition to `cited_text` and `document_title`. The Claude Cookbook's Python code reads the page fields only after checking the type, adding them to a dictionary named `citation_dict` that it built for the citation:

```python
if citation.type == "page_location":
    citation_dict.update(
        {
            "start_page_number": citation.start_page_number,
            "end_page_number": citation.end_page_number,
        }
    )
```